**An investing assistant with a one-line explanation**

A developer's investing assistant has a quote lookup described only as "Gets the stock price for a ticker." She sees it called for questions about company earnings, which it cannot answer.

The fix is the `description` field of the tool definition in the Claude API. Extremely detailed descriptions are by far the most important factor in tool performance. Aim for at least 3–4 sentences, and write more for a complex tool. Cover what the tool does, when to use it and when not to, what each parameter means and changes, and caveats such as information it does not return.

```json
"description": "Retrieves the current stock price for a given ticker symbol. The ticker symbol must be a valid symbol for a publicly traded company on a major US stock exchange like NYSE or NASDAQ. The tool will return the latest trade price in USD. It should be used when the user asks about the current or most recent price of a specific stock. It will not provide any other information about the stock or company."
```